A documentary student is skeptical of tools that edit blindly. Before trying a video plugin in Claude, he wants to know whether it includes anything for examining footage, sound, and layouts, and not only for changing them.

Picsart Media Studio, a Claude marketplace plugin that creates, edits, and renders videos and images, lists these six tools among its set:

```
picsart_media_analyze_audio
picsart_media_describe_video
picsart_media_describe_scene_template
picsart_media_contact_sheet
picsart_media_diff_layouts
picsart_media_layout_lint
```

By their names, the first three concern analyzing audio, describing a video, and describing a scene template. The other three name a contact sheet, a layout diff, and a layout lint. The listing gives the names without further explanation. According to the listing, the plugin works from plain-language requests, so the student describes what he wants in ordinary words.